Claude Sonnet 5.5 is priced per million tokens (MTok) as follows.

| Item | Price |
| :--- | :--- |
| Input | $2 / MTok |
| Output | $10 / MTok |
| 5-minute cache write | $2.50 / MTok |
| 1-hour cache write | $4 / MTok |
| Cache read | $0.10 / MTok |

The three cache rows apply to prompt caching, and the cache read figure is specific to this model, since read prices differ between Claude models. Requests sent through the Batch API get a 50% discount on input and output.